A fraud analyst at an online marketplace wants an AI agent to visit suspicious seller websites. Her worry is that a hostile page could contain text written to take over the agent's behavior.

That attack is called prompt injection. Anthropic's July 22, 2026 article on Outtake, an AI cybersecurity company, calls it a real threat and says that putting an agent in a sandbox or giving it armor is essential. Outtake's Recon Agent faces this risk directly, since it interacts with malicious login pages to see where stolen credentials go. The Outtake team chose Claude for the Recon Agent in part because of its strength against prompt injection.

Model choice was only one part of Outtake's defense. The team also assumed the agent might get hijacked and engineered the surrounding system to contain the damage. The analyst should likewise plan for sandboxing or armor around her agent.